An operations engineer at an online furniture retailer runs a cost-cutting script that adds an automatic cleanup schedule to every storage bucket in the AWS account. One of those buckets holds data from the retailer's Claude-based shopping assistant, and a check on that bucket now fails.

The bucket is a customer-held Amazon S3 bucket for Enterprise Frontier Safeguards (EFS) on Claude Platform, and its lifecycle rules must stay exactly as the setup file wrote them. A bucket fails "Test setup" in the Claude Console, or a later check, in two cases: one of the required rules is missing, or an extra expiry rule has been added.

The fix is to take out the added rule, restore any required rule that the script removed, and exclude this bucket from the script. To keep review files for a different period, use the Terraform variable `review_expiry_days` instead of writing a new rule.